**Q: I pinned an older model for Claude Code on Bedrock, and today at launch it asked whether I want to update the pin. Where did that come from, and what happens if I say yes?**

The prompt comes from the startup model check, in which Claude Code verifies that your Amazon Bedrock account can use the models it plans to run. When your pin is on an older version and your account can invoke the newer one under the same prefix as your pin (`eu.`, for instance), Claude Code offers the update. Accepting makes it save the new model ID to your user settings file and restart. Some pins never trigger this prompt, including one in the `env` block of managed settings and one pointing to an application inference profile ARN.